Nobody at a small translation bureau remembers which custom capabilities were registered for its Claude agents, because the developer tracks them in a spreadsheet that has fallen behind. She wants an admin page that shows the real state and lets her add and remove entries.

Those entries are skills, which an agent references by `skill_id`, and the Claude Skills API manages them through four top-level operations:

| Admin action | Request | Operation |
| --- | --- | --- |
| Add | `POST /v1/skills` | CreateSkill |
| Show all | `GET /v1/skills` | ListSkills |
| Show details | `GET /v1/skills/{skill_id}` | GetSkill |
| Remove | `DELETE /v1/skills/{skill_id}` | DeleteSkill |

Filling the page from ListSkills makes the spreadsheet unnecessary. The Skills API is out of beta and needs no beta header. Requests require `anthropic-version` (for example `2026-10-21`) and an API key in `x-api-key` or `Authorization: Bearer <key>`.